**The environment worker and custom tools in self-hosted sandboxes**

The environment worker can serve custom tools from the sandbox for Claude Managed Agents (beta) sessions that run in a self-hosted sandbox. Custom tools are user-defined tools that Claude requests but doesn't run itself. Among the tools the worker serves can be ones that wrap an MCP server located inside your network. The capability applies to sessions running in a self-hosted sandbox.